**Scope of required assignment on Anthropic's Entra application**

Requiring assignment on Anthropic's Microsoft Entra application, a setting used to limit who can assume the Claude for M365 Amazon Bedrock role, covers every sign-in through that application and not only Bedrock. Per-user configuration, a bootstrap endpoint and Claude for Outlook's mailbox features all fall under it. Every user of those features must be assigned before the setting is turned on. In Outlook, a user who is not assigned sees "Your admin needs to grant you access".